Cutting off Claude's Slack access to a GitHub repository begins with looking for access that would survive, for example through a second Bundle. Next, see how the Claude Tag Bundle lists the repository. A named entry goes away when its list is sent without it, and an empty list removes everything. A repository covered by a wildcard like `acme-labs/*` requires naming the ones to keep in the wildcard's place, a step closed to organizations with restricted changes. All three are Bundle repositories updates in the Claude Tag API (beta, Claude Enterprise only).